**Q: What's this "weather report" thing in oncall-kit? Does the agent decide for itself what counts as stormy?**

The weather report in anthropics/oncall-kit is an opt-in routine that keeps a status canvas updated and labels conditions with one of four mood tiers: sunny, partly_cloudy, overcast or stormy. The agent does not make up the boundaries. In the fictional webshop ONCALL.md, the weather skill reads them from the policy file and never invents them; stormy, for example, is listed as a checkout error rate above 2% and a decline rate above 2.5× baseline. That shop opted in on 2026-07-06, with cadence targets of 10 minutes while a page-severity incident is open, 20 minutes with any incident open, and 60 minutes when quiet.